**Q: I assumed Anthropic matched the interview answers in its discernment study against people's chat history to see if they really check Claude's output. Isn't that how it worked?**

That assumption is wrong. In the September 2026 Anthropic Education Report "How people check Claude's work", interview responses were kept unlinked from three things: the participant's Claude Academy account, their course progress, and their Claude.ai conversation data. The analysis also contains no personally identifiable information. All of the data was self-reported: the findings rest on what 129 Claude Academy participants told Anthropic Interviewer, a Claude-powered qualitative interviewer, about their own habits. Read the results as people's descriptions of how they verify Claude's work, not as behavior measured from their conversations.